# Design note: state, retention and portability for Messages API async tools

This note covers a service that uses async tools, the stable Claude Messages API feature in which an application marks a slow tool call as running and supplies the outcome later.

## State

The service owns the running work. The Messages API derives a call's state from the conversation alone. It doesn't keep a connection open while Claude waits, doesn't time anything out, and doesn't list open calls. The service therefore executes each job, records which calls are running, waits, and sends every result once it's ready.

## Retention

Async tools are eligible for zero data retention (ZDR), and restrictions apply to Covered Models. With no message thread, the feature adds no storage of its own. A message thread isn't ZDR eligible, and its retention covers the entire conversation, running calls included.

## Models

| Family | Supported model IDs |
| --- | --- |
| Fable | `claude-fable-5-2`, `claude-fable-5-1`, `claude-fable-5` |
| Mythos | `claude-mythos-5-2`, `claude-mythos-5-1`, `claude-mythos-5` |
| Opus | `claude-opus-5-6`, `claude-opus-5-5`, `claude-opus-5`, `claude-opus-4-8` |
| Sonnet | `claude-sonnet-5-6`, `claude-sonnet-5-5`, `claude-sonnet-5` |
| Haiku | `claude-haiku-5-5` |

Not every platform offers every model in this table, so the model and platform have to be chosen together.

## Platforms

The feature is stable on the Claude API, Microsoft Foundry, Claude Models on Google Cloud (Anthropic managed and Google managed), Claude Platform on AWS, and Amazon Bedrock. A deployment on Amazon Bedrock (bedrock-runtime) must call InvokeModel, because Converse doesn't support async tools, and it can't use them in AWS GovCloud.